`theme` and `terminalProgressBarEnabled` are two Claude Code settings with a fallback to an older location. The first picks the interface color theme, and the second controls the progress indicator on the terminal tab or taskbar. Both can go in any settings file: user, project, local, or managed. If none of those files sets the key, a value that an older version of Claude Code stored in `~/.claude.json` applies.